**A friend got asked what to do with her personal Claude account when she joined her company. I joined ours and saw nothing. Why?**

The plans differ. On a Claude Team plan, you're prompted to choose how to handle your personal account when you accept the invite. Anyone who doesn't pick right away sees a reminder banner for about seven days, and can also start later at any time from Settings > Account > Close your personal account.

An Enterprise plan shows no prompt when you join. If your company is on Enterprise, switch to your organization account on the web or in Claude Desktop and go to Settings > Account > Close your personal account to begin.